**Department chargebacks that no longer add up**

Each month, a university's finance script pulls Claude Enterprise costs for `chat` and `cowork` and bills departments. The chemistry group's share has shrunk, although its researchers use the Claude Science plugin as much as before.

The cause may be a relabeling. On December 18, 2026, some Claude Science plugin use in Claude Enterprise organizations began counting under the `science` product instead of `chat`, `cowork`, or `chat_cowork_unified`. This applied to the Usage and Cost Analytics API and to the usage and cost reports of the Claude Enterprise Analytics API.

A product filter, which limits a report to the listed products, should add `science` if it lists any of those three. Earlier usage didn't move, so older periods stay under their original products. The `science` product also covers the Claude Science app, so adding it brings that app's usage into the script's totals.